**Q: Thinking only happens when I ask for it, right? So for Claude Haiku 5.5 in a Message Batch, `max_tokens` just needs to fit the visible reply?**

Both halves of that are wrong for Claude Haiku 5.5 (`claude-haiku-5-5`). This model thinks by default, without any request from you, and the tokens it spends thinking count toward `max_tokens`. The limit therefore has to leave space for the thinking and the answer together, however short the answer is.

Anthropic's Python example for the Message Batches API shows the scale: the expected output is one word (positive, negative or neutral), yet the limit is 1024.

```python
params = MessageCreateParamsNonStreaming(
    model="claude-haiku-5-5",
    max_tokens=1024,  # covers thinking plus the label
    output_config={"effort": "low"},
    messages=[{
        "role": "user",
        "content": f"Classify as positive/negative/neutral (one word): {text}",
    }],
)
```